**Worked example: mapping a question-answering project to course lessons**

Nadia is a developer who plans to build an assistant that answers questions about her company's product manuals, using Claude with Amazon Bedrock. She splits the project into four tasks and finds each one in the Claude Academy course "Claude with Amazon Bedrock".

*Task 1: get a conversation running.* In "Working with the API" she needs accessing the API, making a request and multi-turn conversations. The same part holds system prompts, temperature, streaming, controlling model output and structured data, and she can check herself with its 3-minute quiz.

*Task 2: measure answer quality.* The "Prompt evaluations" part, where "eval" is short for evaluation, introduces prompt evaluation and a typical eval workflow. She notes the lessons on generating test datasets and running the eval, plus the two grading lessons, model-based and code-based.

*Task 3: improve the prompt.* "Prompt engineering" comes directly after evaluations in the course order. Its techniques are being clear and direct, being specific, structuring with XML tags and providing examples.

*Task 4: find the right manual passages.* This falls under "Retrieval Augmented Generation" (RAG). Nadia lists text chunking strategies and text embeddings, then the full RAG flow and its implementation. For refining the search, the part offers BM25 lexical search, a multi-search RAG pipeline, reranking results and contextual retrieval.

Her four tasks follow the order in which the course presents these parts, with "Tool use" falling between prompt engineering and RAG.